The meal plan example in the Claude Academy course on Claude with Google Cloud's Vertex AI puts clear and direct prompting into practice. It begins with a weak prompt that simply asks, "What should this person eat?" The clear and direct rewrite is "Generate a one-day meal plan for an athlete that meets their dietary restrictions." The question becomes an instruction, and the new line starts with an action verb.